**Q: A classmate told me the law-student plugin grades IRAC essays but won't rewrite them. True? And what does it have for briefs and outlines?**

Your classmate is right. In the capability list shown after setup by the cold-start-interview skill of the law-student plugin (Anthropic's claude-for-legal repository), `/law-student:irac-practice` grades an IRAC essay on "Structure, issue-spotting, rules, analysis, organization" and does not rewrite it. Two other entries in that list cover your second question. `/law-student:case-brief` takes an opinion and briefs the case in the format you actually use for class. `/law-student:outline-builder` builds or extends a class outline in your format and for your subject, iteratively as you go.